A hotel chain runs a guest-services agent in its own data center and wants it to consult a shared set of house policies without ever rewriting them. The developer has been adding "never edit the policy files" to the prompt and hoping it holds.

Claude Managed Agents (beta) has a setting for this. A memory store is a collection of memories that the agent sees as files in a directory. In a self-hosted sandbox, your worker process downloads the store and syncs it. Attach the policy store to the session with `access: "read_only"`. The agent's `write` and `edit` tools then refuse to change any file inside that store's directory, and the worker never uploads anything from it, so the stored policies stay as they are. The refusal covers those two file tools; shell commands run through `bash` are not blocked locally.